**Read at the start, update at the end**

To avoid re-exploring a code base or revisiting settled decisions, a new agent session begins by reading the memory files left by earlier sessions. To give its successor a correct place to begin, it finishes by revising the progress log, the file that tracks project status, with the completed and the remaining work. These opening and closing habits are steps two and three of the multisession software development pattern, built on the Claude API's memory tool, and they are named subsequent sessions and the end-of-session update.